Before a parent agent in a Claude Agent SDK application reads what a subagent sent back, the text is checked for patterns shaped like instructions. The text being checked is the subagent's final report, the one message that returns from the delegated agent's conversation to the agent that spawned it. Claude Code performs this check in version v2.1.210 and later.